**I'm sketching a `switch` on the command for Claude's text editor tool in TypeScript. How many cases, and where does validation go?**

Four cases. For the Claude API text editor tool (`text_editor_20250728`), `tool_use.input.command` holds one of these values:

| `command` | What your code does |
|---|---|
| `view` | Returns file contents or a directory listing |
| `create` | Writes a file, or overwrites one after backing it up |
| `str_replace` | Replaces exactly one occurrence of a string |
| `insert` | Adds text after a given line |

Validation belongs above the `switch`, because all four commands carry a `path`. That value is untrusted model output. Resolve it to canonical form, confirm that it is inside your fixed project root, and reject the request otherwise. Only then dispatch to the case that reads or writes.